# Readiness checklist: exporting OpenTelemetry spans from Claude Platform

Spans from Messages API requests and Managed Agents sessions reach your observability platform only after your organization adds a *destination*. The destination gives the Claude API two things: the platform's OTLP endpoint and the way to authenticate with it. Confirm these items first.

**1. Platform.** Export has stable status on the Claude API, Claude Platform on AWS, and Claude Models on Google Cloud (Anthropic managed).

**2. Permissions.**

| Setting | Add and change destinations | View destinations |
| --- | --- | --- |
| Claude Console organization | Admin role | Developer role |
| Claude Models on Google Cloud (Anthropic managed) | `roles/claude.admin`, which also opens the Console | `roles/claude.user`, with the API |

On Google Cloud, those are IAM roles. On Claude Platform on AWS, you reach the Console by signing in through the AWS Console.

**3. Models.** Check that your workloads run on a supported model:

- Fable: `claude-fable-5-2`, `claude-fable-5-1`, `claude-fable-5`
- Mythos: `claude-mythos-5-2`, `claude-mythos-5-1`, `claude-mythos-5`, `claude-mythos-preview`
- Opus: `claude-opus-5-6`, `claude-opus-5-5`, `claude-opus-5`, `claude-opus-4-8`, `claude-opus-4-7`, `claude-opus-4-6`, `claude-opus-4-5-20251101`
- Sonnet: `claude-sonnet-5-6`, `claude-sonnet-5-5`, `claude-sonnet-5`, `claude-sonnet-4-6`
- Haiku: `claude-haiku-5-5`, `claude-haiku-4-5-20251001`

**4. Endpoint credentials.** Obtain credentials for the receiving endpoint, for example an API key from your observability platform, before you open the destination form.